**Keeping a starting mode you already chose**

Carmen, a mobile developer on a Max plan, long ago set Claude Code to start in plan mode, which is for exploring code before changing it. Her `~/.claude/settings.json` reads:

```json
{
  "permissions": {
    "defaultMode": "plan"
  }
}
```

She heard that sessions now start in auto mode, where a classifier model reviews actions, and worries an update will override her choice.

It won't. When `~/.claude/settings.json` sets a `defaultMode` other than `auto` and no other settings file sets one, sessions keep starting in that mode.

She may get a question, though. On Pro, Max, Ultra and Team plans, and in sessions that don't fetch feature flags, Claude Code asks once whether to change the setting to auto mode. The question appears in the terminal or the VS Code extension. If Carmen declines, her setting stays as it is.